Only two things change from request to request in Anthropic's Python example of a cached Claude Message Batch: the identifier and the single user message holding the question. The model `claude-opus-5-6`, the limit of 16000 in `max_tokens` and the `shared_system` prompt with its cache-marked document stay fixed. Both changing values come from `enumerate(questions)`, whose index fills `custom_id=f"analysis-{i}"`.

```python
shared_system = [
    {"type": "text", "text": "You are a literary analyst."},
    {"type": "text", "text": large_document_text, "cache_control": {"type": "ephemeral"}}
]

requests = [
    Request(
        custom_id=f"analysis-{i}",
        params=MessageCreateParamsNonStreaming(
            model="claude-opus-5-6",
            max_tokens=16000,
            system=shared_system,
            messages=[{"role": "user", "content": question}]
        )
    )
    for i, question in enumerate(questions)
]
```